`[REQUIRED]` is a label attached to an applied change in the final report of `/claude-api hillclimb`, the workflow that repeatedly runs an eval on a Claude-powered app, edits the codebase and runs it again. The label means the change fixes something broken. A parameter that errors on the target model is the typical example. Changes that are judgment calls carry the other label, `[TUNE]`, so a reviewer can tell repairs from optional improvements.